**Q: Every Swift sample I see for `ClaudeLanguageModel` passes only a model name and a credential. Can I set a timeout, change the endpoint, or turn on something like web search?**

You can do all three. In Claude for Foundation Models, the beta Swift package for using Claude through Apple's Foundation Models framework, the `ClaudeLanguageModel` initializer takes more than `name` and `auth`. It also accepts `baseURL`, which defaults to `https://api.anthropic.com`, and a `timeout`. The `serverTools` parameter configures server-side tools, the category that includes web search and code execution. The two-argument form in those samples works because only `name` and `auth` need to be supplied for a basic setup.